A second signer joins the beta Access Transparency log on 2027-02-05, working next to key `1dff5fe4` without replacing it. Its algorithm is `ml_dsa_65`, and its SHA-256 fingerprint is `acf4766bb0f726acbfadbd97c1234eaafdc2ff8442dbc7e56f4b8ac8528d336a`. Expect to find it in `log_keys`, the key array from the Compliance API's `GET /v1/compliance/transparency_log/keys`, once its signing begins. Signature lines on checkpoints select this key by the key hash `acf4766b`.